**Q: For an AWS key in Anthropic's Terraform provider, I believe I can skip the region because it's already in the ARN. Am I right, and is there anything else to watch?**

You're right. In the `anthropic_external_key` resource, which manages a CMEK external key config, `provider_config.aws` takes two fields: `kms_arn`, the full ARN of the AWS KMS key, and `region`, which is derived from `kms_arn` if omitted.

```terraform
provider_config = {
  aws = {
    kms_arn = "arn:aws:kms:us-east-1:111122223333:key/abcd1234-5678-90ab-cdef-000011112222"
  }
}
```

The ARN above is a sample. Two extra rules apply on Claude Platform on AWS: alias ARNs are rejected, and your organization's own key must be a single-Region key.